A developer at a plant-care advice app wrote a probe that sends one small Claude request per workspace after an encryption alert and prints "OK" or "broken." Ten minutes after an alert it printed "OK" everywhere, and later the app went down.

A Messages API test request on the Claude API, sent in a workspace that uses a customer-managed encryption key (CMEK), has three readings:

| Result | Meaning |
| --- | --- |
| `cmek_key_disabled` or `cmek_key_network_blocked` | The key management service (KMS) refuses Anthropic. |
| `cmek_key_unreachable` | Anthropic can't reach the KMS. |
| Success | The key works, or it stopped working less than an hour ago. |

The early "OK" was therefore inconclusive: requests can succeed for up to 1 hour after a key stops working. The probe should repeat any successful request an hour after `external_key.failed`, the organization webhook event (beta) that raised the alert.